**Forum reply: "Can I just sign up for Claude for commerce?"**

*Question from a developer at an outdoor gear shop: I want an assistant on our site and something to help our ops people. Where do I create an account?*

There is no account to create. Claude for commerce is an open-source blueprint, a reference implementation meant to be forked and adapted, and it is neither a supported product nor a hosted service. Start at the GitHub repository `anthropics/commerce-agents`, which has the code, the setup instructions, and the safety documentation.

Your two wishes match its two agents. Customers use the shopping agent inside your app. The merchant agent serves whoever runs the store, which in your case is operations staff and on a platform could be the sellers. Both come as working implementations on the Messages API, the Claude Agent SDK, and Claude Managed Agents.

Expect integration work. The shopping agent talks to your systems through one backend interface that you write over your catalog, cart, preferences, order, policy, and fulfillment services, and none of its methods places an order or moves money. A separate interface connects the merchant agent to analytics, catalog, inventory, pricing, and campaign systems.

Each agent arrives with five skills:

- **Shopping (loaded on demand):** search and discovery, purchase research, planning toward a goal, customer care, and memory and personalization.
- **Merchant:** performance insights, inventory and operations, catalog and listings, pricing and promotions, and marketing campaigns.

To see it running first, try one of the retail, travel, telecom, or entertainment examples. When you are ready to use your own systems, the blueprint's Claude Code plugin scaffolds the same design against them.